Automatically generated slideshows were among the AI features that drove strong user growth for one presentation software company as generative AI emerged. The company had started out offering an alternative to PowerPoint and Google Slides. That company is Tome, which Anthropic's customer case study describes as later using Claude for an AI sales assistant.